**Where do language runtimes and databases come from in a hosted sandbox?**

*I'm used to provisioning every machine myself. With a Claude Managed Agents `cloud` environment, is the toolchain my job too?*

Not for the basics. Cloud sandboxes in Claude Managed Agents (beta), the Linux containers where sessions run, already include common language runtimes, databases and command-line tools. The Cloud sandbox reference has the full list, so check it before adding anything.

For extras, the environment's `packages` field installs packages before the agent uses the sandbox, through apt, cargo, gem, go, npm or pip. One condition applies: with `limited` networking, an environment that specifies `packages` must also set `allow_package_managers` to `true`, or the API rejects the request with a 400 error.